**Q: The role specs I get from Claude Cowork are decent but don't sound like ours, and I never know which parts to double-check. Any tips?**

Two small changes address those two problems. For voice, drop an example you like into the working folder, the folder on your machine that you've pointed Claude Cowork at. Cowork matches the structure and voice of that example. For review, add this to your prompt:

```
flag anything you're not confident about
```

With that line included, you know where to look first when you go through the draft. Both are practices Anthropic suggests for getting a better draft in its "Open a new role" use case for Cowork.